**Asking about the file that is already open**

A property manager named Tomás has a tenant's long email on one screen and a maintenance spreadsheet on the other. To get help, he copies chunks of each into a separate chat window, explains what they are, and retypes the results by hand.

He can drop the copying with Claude for M365, the Claude-powered add-ins for Microsoft 365. They let him do three things while staying in the app. First, he can chat with Claude about whichever file or email he has open. Second, he can ask Claude to read content or to edit it. Third, he can move work between Excel, PowerPoint, Word, and Outlook. In practice, Tomás opens the maintenance workbook in Excel, asks Claude what it shows for that building, requests an edit, and then carries the work over to a Word notice.